**Q: For a local validate-plugins run, I just execute the scripts in numeric order, from change detection to the report. Correct?**

Correct. A local run of the `validate-plugins` action from anthropics/claude-plugins-community executes seven scripts from `$ACTION_PATH/scripts/`, where `ACTION_PATH` is `.github/actions/validate-plugins`:

```bash
bash $ACTION_PATH/scripts/00-detect-changes.sh
bash $ACTION_PATH/scripts/11-validate-invariants.sh
bash $ACTION_PATH/scripts/20-validate-cli-marketplace.sh
bash $ACTION_PATH/scripts/30-validate-cli-external.sh
bash $ACTION_PATH/scripts/40-validate-cli-local.sh
bash $ACTION_PATH/scripts/41-validate-aux-files.sh
bash $ACTION_PATH/scripts/90-report.sh
```

Change detection comes first. The policy invariants follow, then the marketplace schema check, the external plugins, the local plugin folders and the auxiliary files. The report script runs last. Before starting, export `ACTION_PATH`, `VALIDATE_TMP`, `BASE_REF`, `MARKETPLACE_PATH` and `ALLOWED_HOSTS`, and create the temp directory with `mkdir -p "$VALIDATE_TMP"`.